River-level pages for a kayak rental outfit update often, and its Go assistant needs Claude to read the page without getting a cached copy. The developer knows the four common Anthropic-defined tools (web search, bash, text editor, code execution) and was about to write her own page fetcher.

The Anthropic Go SDK already has a web fetch tool, `WebFetchTool20260318Param`, and setting `UseCache` to false bypasses the cache:

```go
fetch := anthropic.WebFetchTool20260318Param{
    UseCache: anthropic.Bool(false),
}
```

Three more params are worth checking before hand-building anything: `MemoryTool20250818Param` for the memory tool, and `ToolSearchToolBm25_20251119Param` and `ToolSearchToolRegex20251119Param` for tool search. All carry a version suffix and are wrapped in `ToolUnionParam` with the matching `Of*` field. The two tool-search params also need their `Type` enum set explicitly.